Every claude.ai project at a wedding planning platform now carries a vendor-category label except one. It is a classic project (the kind outside the new projects experience), it had no recent spend or chat activity, and the company hasn't turned on the Compliance API. The developer has no ID to send.

The project tag endpoints (beta, header `ce-project-tags-2026-10-09`) need a project ID, and her available lists miss this one. The spend Export CSV shows only projects with spend in a period of up to the last 30 days, and the Claude Enterprise Analytics API shows only classic projects with chat activity in the requested period.

The fallback is to tag the project directly in claude.ai. Someone who can edit that project has to do it, so she sends that person the exact tag to apply.